**My session went idle halfway through the job. How can I tell whether it's waiting on me?**

It's a Claude Managed Agents session with a couple of tools that need approval and one tool that my own app implements.

**Answer:** Check the stop reason on the idle event. When a Claude Managed Agents (beta) session has nothing else to do and a tool call is still waiting, it emits `session.status_idle` with `stop_reason.type` equal to `requires_action`. The `stop_reason.event_ids` array lists the calls waiting on you.

That list isn't limited to approvals. It also includes custom tool calls, which your application runs, that need a custom tool result. Send a `user.tool_confirmation` for calls whose `evaluated_permission` is `"ask"`. In sessions with async tools, this idle event might never arrive.